**Reference: the values that connect Google Cloud to a Claude organization**

Workload Identity Federation (WIF) for Google Cloud needs three Anthropic-side resources: a federation issuer, a service account and a federation rule. The Claude Console wizard builds all three. Reach it from `platform.claude.com/keys/workload-identity` by clicking **Connect workload** and then the **Google Cloud** tile. The values below are identical whether you type them into the wizard or send them to the Admin API.

*Issuer.* This resource names the party that signs identity tokens.

```json
{
  "name": "gcp",
  "issuer_url": "https://accounts.google.com",
  "jwks": { "type": "discovery" }
}
```

The `jwks` type is `discovery` because Google's OIDC discovery document is publicly available. Register this issuer once: Cloud Run, Compute Engine, Cloud Functions, App Engine, and GKE with Workload Identity all fall under it, and rules do the work of separating workloads.

*Rule.* This resource binds a Google service account to an Anthropic service account.

```json
{
  "name": "gcp-inference-worker",
  "issuer_id": "fdis_...",
  "match": {
    "audience": "https://api.anthropic.com",
    "claims": {
      "sub": "104892101234567890123",
      "email": "inference-worker@my-project.iam.gserviceaccount.com"
    }
  },
  "target": {
    "type": "service_account",
    "service_account_id": "svac_..."
  },
  "workspace_id": "wrkspc_...",
  "oauth_scope": "workspace:developer",
  "token_lifetime_seconds": 600
}
```

The `issuer_id` field takes the issuer's `fdis_` ID. Under `match`, `audience` must be the exact value that the workload requests from the metadata server, and `claims` lists the Google account's numeric unique ID and its address. The `target` object holds the `svac_` ID of the Anthropic service account. The last three fields in this example give a `wrkspc_` workspace ID, the `workspace:developer` scope and a token lifetime of 600 seconds.